**Q: Is there a way to run my Google Ads account from inside Claude, or do I have to keep switching tabs?**

There is a plugin for that in the Claude marketplace called Google Ads by Markifact. Markifact makes it, and its stated purpose is to let you create, manage and report on Google Ads in Claude. If you are browsing the marketplace by category, look under Marketing or APIs, since Google Ads by Markifact is listed in both. The listing page has an "Add to Claude" link.